A freelance iOS developer, Tomás, has inherited a fitness coaching app with embedded Zoom meetings. Meeting callbacks are handled in half a dozen screens, and he cannot tell which part of the code should own the meeting's current state.

In the iOS architecture guide of the Zoom plugin's Meeting SDK skill, the relevant part is the meeting orchestration layer. The plugin is a partner-built Claude plugin in Anthropic's knowledge-work-plugins repository. Its guide defines that layer as two things together: "state machine + delegate fan-out". It is the second of four layers, listed after the UIKit/SwiftUI app layer and before the SDK adapter layer.

To follow the guide, Tomás would move state tracking into one state machine and distribute the SDK's delegate callbacks from the same layer. One benefit the guide claims for its layered split is stable delegate/event ordering.